Green, Yellow and Red flags mark where a model's credit metrics stand against covenant thresholds, and any red flags are gathered into a summary. A separate test confirms that the Assumptions tab records the currency, that every tab shares one symbol and scale, and that the units row agrees with the model's currency. Both belong to the audit that Claude performs under the 3-statement-model skill of the model-builder plugin in anthropics/financial-services.